**Q: A user removed their scheduled task yesterday. The transcripts from its past runs should still be retrievable through the Compliance API, right?**

No. Deleting a scheduled task also deletes the sessions that its runs started, and those sessions cannot be recovered through the Compliance API. The remote session endpoints, which Claude Enterprise organizations use for cloud sessions such as Cowork scheduled task runs, stop returning a session once it is deleted.

Remote session transcripts have no default retention period, but that doesn't protect them when the user deletes the task. If you exported the transcripts before the deletion, use those copies. For other tasks, export the transcripts that you must keep on a regular schedule, since a user can delete a task at any time.